Saving what a user chose during an interactive Claude Code slash command can be done with a Markdown file that opens with YAML frontmatter. Single answers fill fields such as `deployment_target` and `environments`; for the multi-select question, each entry under `features` is true when the user picked it. Below the frontmatter comes a short summary:

```markdown
# Plugin Configuration

Generated: [timestamp]
Target: [deployment_target]
Environments: [environments]
```

The basic interactive template in Anthropic's plugin-dev command-development skill stores its AskUserQuestion answers this way, in `.claude/plugin-name.local.md`.